**The Attach Open File setting**

Attach Open File is a setting that Claude Code 2.1.271 added to the VS Code extension. When it is turned off, the file that is open in the editor stops being added to messages. The setting does not remove selected text, which is still attached to messages even with the setting off.